Command-based hooks are one of two plugin hook types in the component schemas of Anthropic's create-cowork-plugin skill (anthropics/knowledge-work-plugins), the other being prompt-based hooks. They are used for deterministic checks and run a shell command. The example sets `type` to `command`, runs `validate.sh` with bash from the plugin's `hooks/scripts/` folder, and uses a `timeout` of 60. `${CLAUDE_PLUGIN_ROOT}` stands for the plugin directory.

```json
{
  "type": "command",
  "command": "bash ${CLAUDE_PLUGIN_ROOT}/hooks/scripts/validate.sh",
  "timeout": 60
}
```